The `tres-erp-rule-suggestions` skill, which the TRES Finance plugin supplies for Claude Code, has a consolidation principle for low-volume partner tags: suggest a catch-all. Revenue or partner tags with few transactions, defined as fewer than 50, should be grouped into a generic income account when ERP rules are designed. The exception is a user who wants dedicated rules for those tags.